**When a trace shows two different model names for one Claude request**

Two situations make the requested model and the returned model disagree on a traced Claude Messages API call: the request used a model alias, or a fallback model handled it. On the Anthropic Python SDK's OpenTelemetry span, compare `gen_ai.request.model` (what was asked for) with `gen_ai.response.model` (what came back). The rest of what came back sits beside it. The `msg_` identifier is in `gen_ai.response.id`, the stop reason is in `anthropic.message.stop_reason`, and the service tier is in `anthropic.response.service_tier`. The SDK's tracing is still in beta, so these names are subject to change.